**A Python `verify` function for Inference hooks**

`verify` below checks an Inference hooks request (Claude Enterprise only) on an AI security server, the service returning verdicts to Anthropic, using only Python's standard library. It returns False for missing headers, an unparseable or stale timestamp, an undecodable secret or an empty key. It compares bytes because `compare_digest` on `str` raises on non-ASCII input. The Standard Webhooks project also publishes verification libraries for most languages.

```python
import base64
import hashlib
import hmac
import time

TOLERANCE_SECONDS = 300


def verify(secret: str, headers: dict[str, str], body: bytes) -> bool:
    lowercased = {name.lower(): value for name, value in headers.items()}
    try:
        message_id = lowercased["webhook-id"]
        timestamp = lowercased["webhook-timestamp"]
        signatures = lowercased["webhook-signature"]
    except KeyError:
        return False

    try:
        signed_at = int(timestamp)
    except ValueError:
        return False
    if abs(time.time() - signed_at) > TOLERANCE_SECONDS:
        return False

    try:
        key = base64.b64decode(secret.removeprefix("whsec_"), validate=True)
    except ValueError:
        return False
    if not key:
        return False

    payload = f"{message_id}.{timestamp}.".encode() + body
    expected = b"v1," + base64.b64encode(
        hmac.new(key, payload, hashlib.sha256).digest()
    )

    return any(
        hmac.compare_digest(expected, candidate.encode())
        for candidate in signatures.split()
    )
```